`TASK_PROMPT` is the environment variable from which the one-shot entrypoint of a Claude Agent SDK ephemeral session (one container per task, destroyed on completion) reads its task. The entrypoint passes the value to `query()` with a 20-turn limit and exits. In TypeScript:

```typescript
import { query } from "@anthropic-ai/claude-agent-sdk";

const prompt = process.env.TASK_PROMPT!;
for await (const message of query({ prompt, options: { maxTurns: 20 } })) {
  console.log(message);
}
```

Python uses `query(prompt=os.environ["TASK_PROMPT"], options=ClaudeAgentOptions(max_turns=20))`. Hitting the limit makes `query()` raise an error.